`target` is an object within a federation rule in the example response of the Claude API's List Federation Rules endpoint, `GET /v1/organizations/federation_rules`. It has `"type": "service_account"`, a `service_account_id` that begins with `svac_`, and a `service_account_name`. The example shows it this way, with a placeholder for the name:

```json
{
  "target": {
    "service_account_id": "svac_01SDCCSbTxrXDpWc1phhtcfK",
    "type": "service_account",
    "service_account_name": "service_account_name"
  }
}
```